Running both halves of a Model Context Protocol (MCP) connection on one machine is the arrangement developers meet most often. An application's server holds the MCP client, and the MCP server that supplies tools, such as a GitHub MCP server, runs locally beside it. In this most common setup, the client and server talk back and forth through standard input/output.